Weaker adherence to certain tool and system prompt instructions, along with a slightly greater chance of interfering with another agent's work, is what Anthropic observed in Claude Opus 5.6 after one system prompt addition. The same addition cut needless requests for permission and left cost nearly unchanged. Developers weighing that exchange should test on their own tasks, including ones where the agent ought to stop, because outcomes varied. The addition is the sample text for reducing unnecessary check-ins, which tells the model when to continue and when to ask.